# Briefing: server routes and access control in the assistant-ui quickstart

**Subject.** Anthropic's assistant-ui quickstart for Claude Managed Agents is a spreadsheet analyst that starts with `npm run dev` and serves at `localhost:3000`. A user drags in `sample_data/sales.csv`, asks a question, and approves each shell command inline before it executes. Its sole credential is Anthropic auth.

**Routes.** The browser talks to six server routes:

| Route | Purpose |
|---|---|
| `/api/sessions` | list, create and archive against `/v1/sessions` |
| `/api/sessions/{id}/events` | replay of the session's events |
| `/api/sessions/{id}/stream` | SSE tail of the event stream, opened first |
| `/api/sessions/{id}/messages` | sends `user.message` |
| `/api/sessions/{id}/confirm` | sends `user.tool_confirmation` |
| `/api/sessions/{id}/files` | upload through the Files API plus `resources.add` |

**Risk.** Five of these routes take a session id supplied by the browser, and that id becomes an API path parameter. The server's key can see the whole workspace, so without a check a guessed id could read it.

**Control.** Every route under `/api/sessions/[id]` runs the id through `ownedSession()` in `lib/owned-session.ts` before doing anything else. The id passes only if it meets all five conditions:

- it parses;
- it resolves;
- it belongs to the quickstart's agent;
- it carries the quickstart's metadata tag;
- it is not archived.

**Files.** Files never exist outside a session in this app. Uploads post to `/api/sessions/[id]/files`, and a download compares the file id with that session's own file set before any byte moves.